Warehouse pickers ask a handheld scanner where items belong, and the Claude-powered answers take long enough that they keep walking without them. The developer intended to swap the model in one round, lower `effort` in the next and adjust thinking in a third.

Changing one thing per round is how an eval hill-climb works, and it cannot test settings in combination. Cutting latency is therefore split into two jobs. A latency search goes first: it measures model, effort and thinking together, then tries the other changes in combination on the best of those configurations. The hill-climb loop, which reruns a fixed eval each round, supplies the saved state and climbs prompt-text changes once the search has fixed the model and effort. For the scanner, rewording the system prompt waits until those two settings are settled.